**Versioning a Managed Agents vault without its secrets**

Only the container of a Managed Agents vault is described in the repo, and the credentials that it stores are never written there. What gets committed is a display name, set with the `display_name` field, plus metadata if wanted. Anthropic's `ant` CLI, version 2.18.0 or later, creates or updates the vault from that short definition when `ant apply` runs:

```sh
ant apply vaults/team.yaml
```

The YAML file passed in that command is called a vault file.